A volunteer who maintains the website of a regional cycling club has been asked by the committee to improve how the site shows up in search. He has no budget for a consultant and does not know where to begin: should he dive into fixes, or first find out what is wrong?

The marketplace listing for the SEO & GEO & AEO Optimizer - Automations.app plugin, on claude.com, gives an order of steps. It recommends starting with a free website audit at https://automations.app/seo-optimizer/. After that, the listing says to use the plugin's 19 skills, which cover technical SEO, GEO, AEO and AI search readiness. For the club's volunteer, that means running the club's site through the free audit first, at no cost, and then turning to the plugin's skills as the second step.